The daily re-read is a once-a-day run of the loop that a SIEM (security information and event management) integration uses to read Security posture activities from the Compliance API Activity Feed. The loop is unchanged except that its look-back window is 15 days in place of 4 hours. With that window it also reads an activity that becomes queryable up to 14 days after its `created_at`.